A woman who runs an online marketplace for local craftspeople asks Claude to help close her month. Her Stripe payouts don't follow the pattern she'd expect from an ordinary shop, and she worries they point to errors.

The month-end-prep skill in Anthropic's Small Business plugin anticipates this case. Its settlements reference warns that when a user runs a platform on Stripe Connect, individual transfer payouts may look unusual. The account type changes how the payouts should be read, so the reference tells Claude to ask the user to confirm their Stripe account type if payout patterns don't match expectations. For the marketplace owner, that means a direct question about whether her account is a platform account on Stripe Connect, and her answer may account for the odd-looking transfers.